**From test users to deletion**

An app's life can include a period with test users, a moment of publication, later changes, and eventually removal. Each of these is something a developer can do for an app that relies on Linked billing in Claude Platform OAuth: test users can be added, the app can be published, and it can be changed or deleted. Because Claude Platform OAuth is still a Beta Service, production use might not be appropriate, and its behavior, parameters, and endpoints are subject to change.